A car-wash subscription app runs in the UAE region, `me-central-1`. The developer has spent an hour looking for a Middle East routing option for the Claude-powered booking assistant.

There isn't one. For the Messages API on Claude in Amazon Bedrock (the `bedrock-mantle` endpoint), the UAE region lists a single endpoint type, Global. Global routes requests dynamically across all available regions for maximum availability and has no pricing premium.

Two alternatives found in some other regions are absent here. Inference profiles, which route across several regions within a geography, exist for US, EU, JP and AU only. "In-region only" routing, which goes directly to one region without a profile, isn't listed for the UAE either.

Cape Town (`af-south-1`), Tel Aviv (`il-central-1`) and São Paulo (`sa-east-1`) are in the same position. The developer should plan the assistant around Global.